`created_at` and `updated_at` are the two timestamp attributes of the `anthropic_beta_rbac_group` data source in the Anthropic Terraform provider (public beta). Each is a read-only String holding an RFC 3339 timestamp:

```
created_at (String)
updated_at (String)
```

The first records when the RBAC (role-based access control) Group was created, and the second records when the group was last updated.